**Q: Claude Tag just replied to a latency page, named a recent deploy as the cause and is waiting for my OK to roll back. I've been on call for years and don't like rubber-stamping. What's worth verifying first?**

Check the order of events. Open the pull request that Claude Tag linked in the alert's thread, open the latency dashboard, and confirm that the deploy came before the latency rise. If the timing holds, approve in the thread, since Claude runs the rollback only after the on-call engineer approves it there. If the latency was already climbing before the deploy, reply in the same thread to correct Claude.